Partner-operated platforms for Claude are Amazon Bedrock and Claude Models on Google Cloud (Google managed). These platforms set their own retirement schedules, so a Claude model's lifecycle status and its dates can differ there from those on Anthropic-operated platforms such as the Claude API. Separate model tables exist for Amazon Bedrock (`bedrock-mantle`), Amazon Bedrock (`bedrock-runtime`), and Claude Models on Google Cloud (Google managed), and those are the tables to consult.